**Q: We're an in-house team, and I noticed "matter workspaces" mentioned in the termination-review skill of Anthropic's employment-legal plugin. Do we have to pick a matter every time, and could files from different matters get mixed?**

Not by default. For in-house users, `Enabled` under `## Matter workspaces` in the practice-level CLAUDE.md is `✗`, so the skill uses practice-level context.

If workspaces are enabled and no matter is active, the skill has Claude ask which matter applies. You run this command or say `practice-level`:

```
/employment-legal:matter-workspace switch <slug>
```

Claude is then told to load the active matter's `matter.md` for matter-specific context and overrides, and to write outputs to `~/.claude/plugins/config/claude-for-legal/employment-legal/matters/<matter-slug>/`. It is instructed never to read another matter's files unless `Cross-matter context` is `on`.